A developer calling Claude Haiku 4.5 through the Claude API can name the model in two ways. To refer directly to the pinned snapshot, use the ID that ends in a date-style suffix; for a shorter name, use the alias without the suffix. The alias `claude-haiku-4-5` is offered for convenience and points to the snapshot `claude-haiku-4-5-20251001`, which is the model ID itself.

```
claude-haiku-4-5  ->  claude-haiku-4-5-20251001
```